# How to add a source to the Enterprise Search plugin

The Enterprise Search plugin, published in Anthropic's anthropics/knowledge-work-plugins repository on GitHub, works with any MCP-connected source. A source here is a tool such as chat, email or a wiki that is exposed through an MCP server. Connection guidance comes from the plugin's `source-management` skill, which is marked `user-invocable: false` and which also detects available sources, orders them by priority and manages rate-limit awareness.

**To add a new or custom source:**

1. Add the MCP server configuration to `.mcp.json`.
2. Authenticate if the server requires it.
3. Run a search. The new source is included in subsequent searches automatically.

The plugin's search and digest commands pick up new sources from the tools that are available. The skill's test is simple: when a tool prefix is available, the matching source counts as connected and searchable.

**If a user asks about a tool that is not connected,** the skill gives Claude this message to show:

```
[Tool name] isn't currently connected. To add it:
1. Open your MCP settings
2. Add the [tool] MCP server configuration
3. Authenticate when prompted

Once connected, it will be automatically included in future searches.
```

**If a user searches with few or no sources connected,** the skill tells Claude to state how many are connected, list them, and suggest adding others in MCP settings. Its suggested message ends with the reason: "The more sources you connect, the more complete your search results."